**Q: User tries to get Claude for Intune from Company Portal and sees "This device needs to be managed before you can install apps." The iPhone is on Apple User Enrollment. What's wrong?**

Apple User Enrollment explains the message. Microsoft Intune can't install an app that was added as an "iOS store app" on devices enrolled that way, so Company Portal shows that text instead.

Have the employee install Claude for Intune, the managed version of Claude for iOS for Enterprise plan organizations, from the App Store on their own. It is listed there as "Claude Intune". Before they sign in, make sure an Intune app-protection policy that includes the app is assigned to them, or the app will sign them out.